A vice president of engineering has run a small trial of an AI coding tool with one team. The trial is ending, and she has to propose how the rest of the department will adopt it. She wants written guidance that covers the whole path, from the first experiment to everyday use.

Anthropic publishes a guide on claude.com about scaling agentic coding across an organization, and it addresses her case. Its foreword opens with the line "How to transform your engineering organization with Claude Code, from pilot to production." Claude Code is the agentic coding tool that the guide names. The guide's stated purpose is to share best practices for rolling out agentic coding tools across an organization, so she can read it while drafting a plan that takes her pilot into production.